The team behind a pest control scheduling assistant keeps a spreadsheet of which backup models seem to work for refused requests, filled in by trial and error. A wrong guess costs a 400 `invalid_request_error`:

```text
'{entry}' is not a valid fallback target for '{model}'. See this model's `allowed_fallback_models` on GET /v1/models/{model}.
```

The spreadsheet isn't needed. Server-side fallback, a beta on the Claude API that retries a refused request on another model, publishes each model's permitted targets in the `allowed_fallback_models` field. To read it, call GET /v1/models/{model} for the model that the assistant requests, for example `claude-opus-5-5`, and send the `server-side-fallback` beta with that call, such as `server-side-fallback-2026-07-01`. The entries in the request's `fallbacks` list are then chosen from that field. Naming the requested model itself, or a model that the team can't access, triggers the same error.